**Q: If I update the claude-for-legal Product Counsel Plugin, I lose my settings and have to set everything up again, don't I?**

No. Anthropic's claude-for-legal Product Counsel Plugin stores its configuration, called the practice profile, in a file that survives plugin updates:

```
~/.claude/plugins/config/claude-for-legal/product-legal/CLAUDE.md
```

The profile isn't static, either; it improves as you use the plugin. The plugin's skills tell you when an output relied on a default that you should tune. You then have three ways to change the profile: re-run setup, edit the file directly, or tell a skill to record a new position.